A ferry operator's service-notice generator fails with 402 `linked_organization_billing_unavailable`. The vendor makes ordinary, non-streamed Claude API calls and isn't sure whether to say "buy credits" or "check your account."

Under linked billing in Claude Platform OAuth (beta), which charges usage to the customer's organization, this code has two readings. Arriving before a reply starts, it means Anthropic can't bill the organization, for example because it's suspended, and the response gives no reason. Arriving after Claude has started a reply, it usually means the credit ran out, though a suspension can cut a reply too.

Without streaming, both arrive as HTTP `402`, so the vendor follows both: ask the ferry operator to check their Claude account and billing status with Anthropic, and to buy credits on their Billing page. Having no credit when the request arrives produces `linked_organization_spend_limit_reached` instead.